Customers of a smart-thermostat maker send tickets about pairing failures at all hours. The developer wants drafted replies waiting each morning, without someone on the night shift confirming every step the agent takes.

On Claude Managed Agents (beta), three built-in tools are enough for this support agent. It uses `read` and `write` for the draft and `web_fetch` for the help center. The Python `configs` list of its `agent_toolset_20260401` entry, with all other tools disabled in `default_config`, looks like this:

```python
configs = [
    {"name": "read", "enabled": True,
     "permission_policy": {"type": "always_allow"}},
    {"name": "write", "enabled": True,
     "permission_policy": {"type": "auto"}},
    {"name": "web_fetch", "enabled": True,
     "allowed_domains": ["help.example.com"],
     "permission_policy": {"type": "auto"}},
]
```

With `auto`, the server evaluates each call. Neither `write` nor `web_fetch` needs `always_ask`, which holds calls for approval: a ticket that steers the agent toward them could only change sandbox files or open help center pages.